The rollout team for an enterprise Claude Cowork deployment should include the Primary Owner (there is one per organization, so confirm who holds the role), a DNS admin and an IdP (identity provider) admin, and one connector owner per data source, such as M365, Slack, or Google Workspace. The DNS and IdP part is already done for organizations on Claude Enterprise. An MDM admin joins if the deployment is central. Later steps stall if these people aren't looped in early.